Turning off dynamic workflows on a self-hosted Claude Managed Agents server blocks more than new runs. Agents that have workflows also lose the ability to start sessions, so consider which agents are affected before making the change. The feature is on unless disabled. The key that controls whether agents can start workflow runs is `workflows.enabled` (`CMA_WORKFLOWS__ENABLED`), and `false` is the value that shuts it off.